**Does Amazon Bedrock list Claude Haiku 5.5? A Python check**

You may want a script to report whether one particular Claude model appears in Amazon Bedrock's catalog. Fetch the base model IDs of all Anthropic models, then look for the one you care about, here `anthropic.claude-haiku-5-5` for Claude Haiku 5.5. Boto3 (Python) supplies the IDs through a client for the `bedrock` service and its `list_foundation_models` method.

```python
import boto3

bedrock = boto3.client(service_name="bedrock")
response = bedrock.list_foundation_models(byProvider="anthropic")

for summary in response["modelSummaries"]:
    if summary["modelId"] == "anthropic.claude-haiku-5-5":
        print(summary["modelId"])
```

Remove the `if` line and unindent `print` to see every Claude base ID.